A small e-commerce team pointed its shopping agent's transcript storage at the Redis instance that already served as a page cache. During a busy sale, several conversations disappeared with no error anywhere.

The team uses the reference Redis `SessionStore` adapter from the Claude Agent SDK for TypeScript examples, which keeps session transcript entries in Redis lists. When Redis evicts keys to free memory, session data is dropped silently. The adapter should run with eviction turned off:

```
maxmemory-policy noeviction
```

Using a dedicated DB is the alternative.

Growth then needs attention of its own, because the adapter's lists are unbounded. If old sessions should expire, the team has to implement a TTL (time to live) itself, using Redis `EXPIRE` in a subclass of the adapter. The adapter is a reference implementation and is not maintained as production code.